**Whether SDK users can observe an MCP deprecation period**

A feature in the Model Context Protocol can stay Deprecated for at least twelve months on paper without SDK consumers ever noticing. The deciding factor is how long Tier 1 SDKs, as classified under SEP-1730's tiering system, go on supporting each specification revision. This dependency was recorded as an open question in SEP-2596, the Specification Feature Lifecycle and Deprecation Policy created 2026-04-17, which established the window but left the revision support duration to a SEP-1730 amendment.